Halfway through a long refactoring afternoon, a backend developer notices that Claude Code has started suggesting `npm install` again, even though she said at the start that the team uses Bun. The conversation had grown long enough to be compacted. Compaction is what Claude Code does when Claude's context window fills up: it summarizes the conversation to free space, and important details can get lost along the way.

Hooks address this. A hook is a shell command that Claude Code runs at a specific point in its lifecycle. She adds one on the `SessionStart` event and sets its matcher to `compact`, so it runs after every compaction. Claude Code takes whatever plain text that command prints to stdout and adds it to Claude's context, which puts her critical reminders back each time the conversation is summarized.